# Three ways to look at a deck: `--drill`, `--review` and `--stats`

The flashcards skill (`/law-student:flashcards`) in the law-student plugin of Anthropic's claude-for-legal repository keeps each subject's deck in a single markdown file:

```
flashcards/
└── [subject]/
    └── cards.md
```

Every card carries its own bucket and review metadata inline. A bucket is the card's stage of progress, such as `new` or mastered. The skill admits that this layout is not optimal for very large decks of more than 500 cards, and calls it fine for typical law school deck sizes. Three modes use that deck for different purposes.

| Mode | What it covers | What it is for |
|---|---|---|
| `--drill` | Cards chosen by priority, one at a time | Studying |
| `--review` | All cards in a subject, grouped by bucket | Scanning the deck and adjusting card content by hand |
| `--stats` | Per-subject totals | Checking progress |

`--drill` is selective. Due cards lead, meaning those with `next_review <= today` whose bucket is not mastered, and unattempted new cards follow. Mastered cards come up as a fallback: with nothing due and nothing new, Claude is told to ask whether the student wants to review them for decay prevention.

`--review` leaves nothing out, which suits a student who wants to see what a deck holds or fix a card's wording.

`--stats` gives four figures for each subject: total cards, distribution across buckets, cards due today and cards reviewed this week. It also highlights any card that has bounced down to `new` more than twice. The skill treats those as stuck concepts worth drilling verbally through `/law-student:socratic-drill`.